**Q: Exact commands in the claude-automation-recommender example for sound and "Claude is waiting" alerts?**

The `hooks-patterns.md` reference of that skill, in the claude-code-setup plugin, gives two example Notification hooks, which run when Claude Code sends notifications. For the `permission_prompt` matcher, which fires when Claude requests permissions, the command is:

```
afplay /System/Library/Sounds/Ping.aiff
```

For the `idle_prompt` matcher, which fires when Claude is waiting for input (60+ seconds idle), the command is:

```
osascript -e 'display notification "Claude is waiting" with title "Claude Code"'
```

Inside the JSON configuration the second command's double quotes are escaped with backslashes:

```json
"command": "osascript -e 'display notification \"Claude is waiting\" with title \"Claude Code\"'"
```